**I added `--format json` to `tools/list --app-info` in the MCP Inspector CLI, expecting one JSON object, but I still get a line per tool. What am I doing wrong?**

Nothing. `--method tools/list --app-info` checks every tool for an MCP App UI over a single connection, and it always emits NDJSON, meaning one JSON line per tool, whatever `--format` says. The `--format json` option reshapes only the single-tool output of `tools/call --app-info`.

Process the lines as a stream. This keeps only the tools that have an app:

```bash
mcp-inspector --cli <server> --method tools/list --app-info | jq -c 'select(.hasApp)'
```

Substitute your own server target for `<server>`.